**We turned off Claude Code's auto-updater, so I assume our plugins are frozen too. Any way around that short of re-enabling everything?**

You don't have to re-enable the main updater. Claude Code has a separate environment variable, `FORCE_AUTOUPDATE_PLUGINS`. With it set to `1`, plugin auto-updates are forced on even though `DISABLE_AUTOUPDATER` has disabled the main auto-updater. Leave your existing `DISABLE_AUTOUPDATER` setting as it is and add the plugin variable beside it.

For one terminal session on macOS, Linux or WSL:

```bash
export FORCE_AUTOUPDATE_PLUGINS=1
claude
```

To apply it every time `claude` runs, put it under the `env` key of `~/.claude/settings.json`:

```json
{
  "env": {
    "FORCE_AUTOUPDATE_PLUGINS": "1"
  }
}
```